**Q: How should we govern agents that have their own accounts and work for days?**

The way you govern people, says Jason Clinton, Anthropic's Deputy CISO. His CISO's guide to agentic AI reports that agents holding their own accounts and running multi-day workstreams already operate inside Anthropic and other organizations with tools like Claude Tag. For these agents he lists four things: identity, least privilege, monitoring, and an insider-risk program that can respond in minutes. Clinton recommends building this capability now on low-risk agents. In his view, organizations that do so will be ready to say yes when the high-autonomy use cases arrive.